**Both Agent Sandbox APIs answer, yet the move cannot wait**

Seeing `v1alpha1` and `v1beta1` both served on a Google Kubernetes Engine (GKE) cluster is no reason to postpone migrating self-hosted Claude Managed Agents sandboxes, since unmoved ones can break in that state. It occurs on GKE 1.36.3-gke.1767000 or later, but before 1.37.2-gke.1325000. Stop automatic upgrades with a maintenance exclusion and move to `v1beta1` right away, completing the move while the exclusion lasts. A 1.37 cluster takes `no_upgrades`, which GKE allows only for a limited length. A 1.36 patch from 1.36.3-gke.1767000 takes `no_minor_upgrades`.